**Hi! Planning question. We renamed an old organization webhook endpoint after enabling our own encryption key, but never touched its signing secret. Surely it's still independent of our key?**

It isn't. For organization webhooks (beta on the Claude API), one value encrypted with your default workspace's customer-managed encryption key is enough to make the endpoint depend on that key. Your rename was an update, and any update encrypts the endpoint's `name` and `description` with the key, even though the secret remains under Anthropic's key.

From then on, whenever Anthropic can't use your key, deliveries to that endpoint fail, and so do the Admin API requests that need the key. Those requests usually return a `500` error, though not always.